How financial institutions put autonomous AI systems to work, improving operations while dealing with regulatory complexity and risk, is the question taken up in an Anthropic piece dated October 30, 2025. It appeared under the Claude Platform product and carries the title "Building AI agents for financial services".